Subtotal: For Brands is a plugin listed in the Claude marketplace. It has two main uses. A brand can ask questions about the verified retail purchases that its customers share with it, and it can manage which retailers appear in Subtotal Link. The purchase data comes from Subtotal, a service that connects brands to purchase history that consumers choose to share from their retailer accounts.